**Nearest-neighbor retrieval with unit-length vectors**

An embedding model turns a piece of text into a vector, and semantic search finds the stored vector closest to the vector of a query. Anthropic offers no embedding model, so developers building on Claude use an outside provider such as Voyage AI by MongoDB. Two properties of Voyage AI's embeddings shape how retrieval code is written.

The first is length. Every Voyage AI embedding is normalized to length 1. Cosine similarity is the dot product of two vectors divided by their lengths, so when both lengths equal 1, the two measures coincide. A bare `np.dot` from NumPy therefore scores documents correctly, and no division step is needed.

The second is the role of each text. The `embed()` method of the `voyageai` Python client takes an `input_type` argument. Texts in the searchable collection are embedded as `"document"`, and the text being searched for is embedded as `"query"`.

Together these give a complete retriever in a few lines, here with the `voyage-4` model:

```python
import numpy as np
import voyageai

vo = voyageai.Client()

documents = [
    "Bees pollinate flowering crops.",
    "Glaciers carve valleys over long periods.",
]
query = "How do valleys form?"

doc_embds = vo.embed(documents, model="voyage-4", input_type="document").embeddings
query_embd = vo.embed([query], model="voyage-4", input_type="query").embeddings[0]

similarities = np.dot(doc_embds, query_embd)
print(documents[np.argmax(similarities)])
```

The query goes into `embed()` inside a one-element list, and `[0]` takes its single vector back out. `np.dot` yields one score per document, and `np.argmax` gives the position of the highest score, which is also the position of the nearest document in `documents`.